**I upgraded from Pro to Team last week. I assumed the public Claude Code session links I'd already sent out would stay public, but a friend says one won't open.**

That assumption doesn't hold. If you share a Claude Code session with a **Public** link and afterwards upgrade your plan to Team or Enterprise, the link follows the sharing rules for Enterprise and Team accounts, so earlier recipients may lose access.

Under those rules the visibility options are **Private** and **Team**, and it's other members of your claude.ai organization who may be able to open a shared session. For a cloud session, recipients also need access to each of its private repositories through their connected GitHub account. A friend outside your organization can't open a **Team** link.